Locating a particular item in Dropbox can start from any of four things a user knows about it: its name, a keyword, its type, or where it is stored. Claude can run searches on each of those across files and folders, and it can also look through folder and file metadata. These abilities are the first key feature listed for the Dropbox plugin in the Claude plugin marketplace.